A staff engineer runs a monthly reading group and needs a piece about coding agents at a company with a very large code base. He would like a real conversation with someone senior, long enough to argue about.

The Q&A titled "Office Hours: Asynchronous coding and the end of the IDE with Spotify" fits that need. Boris Cherny, Creator of Claude Code at Anthropic, interviewed Niklas Gustavsson, Spotify's Chief Architect and VP of Engineering. The introduction names three themes: life after the IDE (the integrated development environment in which programmers edit code), throwing agents at 20 million lines of code, and why the fundamentals still apply. The interview belongs to the Office Hours with Boris Cherny series and appears as a full transcript, so the group can quote both speakers directly.